**What a multiagent session gains (Claude Managed Agents, beta)**

A multiagent session, where a coordinator agent delegates to subagents, brings two practical benefits. The first is parallelism: the threads that carry delegated pieces run at the same time within one container. The second is economy of context. Every delegated piece starts in a fresh context window, and the only thing returned to the coordinator is the subagent's report, which keeps the coordinator's own context small.